A logistics customer tells its fleet maintenance vendor that only the dispatch agent may open work orders. The vendor's developer plans an allowlist, but wonders which ID shows up when the call comes from an inline agent or from an outcome evaluation.

Workload authorization grants in Claude Managed Agents (beta, available by request) answer this in the `agent_id` claim. A grant is a short-lived JWT sent to the vendor's token endpoint, and Anthropic sets `agent_id` to the ID of the agent that makes the call, for example `agent_011CYm1BLqPXpQRk5khsSXrs`. For an inline agent or an outcome evaluation, the claim holds the ID of the session's agent. The vendor can narrow access by `agent_id` when applying the customer's policy, and those two kinds of call will match the allowlist entry for the session's agent.